**Q: Why does my TypeScript Agent SDK session keep reusing the system prompt from its first request? I want it rebuilt each time, and my prompt is just a string.**

Set `snapshot: false` inside `systemPrompt`. With it, the prompt is rebuilt on every request instead of being reused from what the session recorded on its first request. A bare string has nowhere to hold that field, so switch your custom prompt to the `{ type: 'custom', prompt }` form:

```typescript
import { query } from "@anthropic-ai/claude-agent-sdk";

const result = query({
  prompt: "Analyze this code",
  options: {
    systemPrompt: {
      type: "custom",
      prompt: "You review TypeScript code.",
      snapshot: false,
    },
  },
});
```

The `claude_code` preset object accepts `snapshot` too. Both the `{ type: 'custom' }` form and the `snapshot` field require TypeScript Agent SDK v0.3.257 or later.